**Q: I used to follow the MCP Primitive Grouping Interest Group and can't find it anymore. Did it get disbanded?**

It was renamed rather than disbanded. On 2026-09-21, the Model Context Protocol (MCP) group called Primitive Grouping was renamed Progressive Disclosure and converted from an Interest Group to a Working Group. Its initial charter was dated 2026-06-18. Look for it now as the Progressive Disclosure Working Group, which explores how MCP primitives (Tools, Resources, Prompts and Tasks) might be organized beyond the protocol's flat lists. Its GitHub repository is `modelcontextprotocol/progressive-disclosure-wg`, and its channel on the MCP Contributors Discord is `#progressive-disclosure-wg`.